Every Monday, Sam, a support team lead in Seattle, sets himself a reminder to ask for the same check on whatever help articles arrived the week before. Twice now he has forgotten.

When new documents keep arriving and the check never changes, Claude Tag can run the review on a schedule, so nobody has to ask each time. Sam posts once in the Slack channel:

```text
@Claude every Monday at 9am Pacific, check the shared folder for documents added in the past week, review each against the review checklist, and post the findings here.
```

The word "Pacific" has to stay in, or be swapped for the team's own timezone. Claude Tag schedules run in UTC, so the message should always state which timezone is meant. Claude reads the folder and checklist from the channel's connected docs tool.